An infrastructure engineer works on a build server over SSH from the Code tab of Claude Desktop. He opens the project's standing guidance to fix a wrong path, finds that he can read it but can't type in it, and suspects a bug.

View-only access is a normal possibility in this kind of session. The session details panel, the cards beside the chat, includes an **Environment** card. In an SSH session or a WSL session, if that card shows **Instructions** and **Memory**, both can be viewed, but either one may be view-only.

The way to change a view-only item is to ask Claude. The engineer types a request in the chat, such as "Update the instructions so the build path points to the new directory." A teammate in a WSL session handles view-only instructions or memory the same way.